**Can scripts in my Agent Skill just crash and let Claude sort it out?**

*Claude can read a traceback, so a bare `return open(path).read()` seems adequate.*

The recommended principle for scripts bundled in an Agent Skill is "solve, don't defer": the script deals with error conditions itself and doesn't hand the failure to Claude. Here is the Python version that does so:

```python
def process_file(path):
    """Process a file, creating it if it doesn't exist."""
    try:
        with open(path) as f:
            return f.read()
    except FileNotFoundError:
        # Create file with default content instead of failing
        print(f"File {path} not found, creating default")
        with open(path, "w") as f:
            f.write("")
        return ""
    except PermissionError:
        # Provide alternative instead of failing
        print(f"Cannot access {path}, using default")
        return ""
```

On `FileNotFoundError`, the function prints a message, creates the file with default content and returns `""`. On `PermissionError`, it prints a message and returns a default. Your one-liner would simply fail in both situations.